A DevOps administrator, Rahul, heard that Claude Code gives Claude only the start of certain oversized instruction files. His repository has dozens of them, and he wants to know which ones to measure.

The per-file size limit in question applies to files that load on demand:

- `CLAUDE.md` and `CLAUDE.local.md` in a subdirectory of the directory where Claude Code was started, along with the files they import with `@path`
- Rules files in a subdirectory's `.claude/rules/`
- Path-scoped rules, which load when Claude works with matching files, in the project's `.claude/rules/` or in `~/.claude/rules/`

So `infra/CLAUDE.md`, whatever it imports, and his personal path-scoped rules all belong on Rahul's list when he starts Claude Code from the repository root. Before v2.1.309, Claude Code didn't apply this limit to on-demand files.